**I figured I'd start my Zoom Windows chat feature by writing the send function. Is that where the Zoom plugin's example begins too?**

It isn't. The Windows Meeting SDK chat example in the Zoom plugin for Claude (anthropics/knowledge-work-plugins) makes the chat event listener its first step; initializing the chat controller is step 2 and sending messages is step 3. The listener is a class, named `MeetingChatEventListener` in the example, that inherits from the SDK's chat event interface:

```cpp
class MeetingChatEventListener : public ZOOMSDK::IMeetingChatCtrlEvent
```

It overrides eight callbacks. Five concern messages and chat state: `onChatMsgNotification`, `onChatStatusChangedNotification`, `onChatMsgDeleteNotification`, `onChatMessageEditNotification` and `onShareMeetingChatStatusChanged`. The other three concern files: `onFileSendStart`, `onFileReceived` and `onFileTransferProgress`.